`Trigger`, `Keep` and `ClearAtLeast` are fields of `BetaClearToolUses20250919EditParam`, the Anthropic Go SDK edit for clearing old tool results (Claude API beta `context-management-2025-06-27`), and their shapes differ. `Keep` is a plain `BetaToolUsesKeepParam` struct, and `ClearAtLeast` is a plain `BetaInputTokensClearAtLeastParam` struct. `Trigger` is a union, `BetaClearToolUses20250919EditTriggerUnionParam`, set through a variant such as `OfInputTokens`.

```go
// example values
Trigger:      anthropic.BetaClearToolUses20250919EditTriggerUnionParam{OfInputTokens: &anthropic.BetaInputTokensTriggerParam{Value: 30000}},
Keep:         anthropic.BetaToolUsesKeepParam{Value: 3},
ClearAtLeast: anthropic.BetaInputTokensClearAtLeastParam{Value: 5000},
```